An engineering manager might ask which environments the team runs Claude Code in, and how much of the usage is remote. The Claude Code Analytics API supplies both answers on each daily record. Remote sessions are flagged `true` and local sessions `false` in the `is_remote` field. The terminal or environment, for example `tmux`, `vscode` or `iTerm.app`, is given in `terminal_type`. Grouping a day's records by these two fields produces the breakdown the manager wants.